A film-subtitle review studio wants its history view to record which agent, at which version, handled each reel. For some workers both columns come up empty, and the names are ones nobody on the team configured.

Those workers are inline agents: agents that a workflow defines for itself during a workflow run, under dynamic workflows in Claude Managed Agents (beta, `managed-agents-2026-04-01`). On such a thread, `agent` has `type: "inline"` and shows the `name`, `description` and `system` the workflow gave it. Its remaining fields describe what that agent runs with. Three fields are absent: `id`, `version` and `multiagent`.

The view should check the type first and store the descriptive fields, as in this Python snippet:

```python
agent = thread["agent"]
if agent["type"] == "inline":
    record = (agent["name"], agent["description"], agent["system"])
```